An outside counsel reviewing a client's draft policy change wants to tell which citations came from the Federal Register and which still need checking. The earlier analysis had those labels, and he fears they were lost during drafting.

The `/policy-redraft` skill in the regulatory-legal plugin of Anthropic's claude-for-legal repository is written to preserve them. Its upstream inputs come from two other skills: `policy-diff`, which performs per-requirement gap analysis, and `gap-surfacer`, the gap tracker. Claude is told to carry their source tags and `[verify]` flags through into the redraft.

The source tags include `[Federal Register]`, `[web search — verify]`, `[model knowledge — verify]` and `[user provided]`. A `[verify]` tag marks an item, such as a date, threshold or citation, that came from model knowledge or an unverified source.